An engineer wiring up a multi-agent workflow for contest math wonders whether the agent that cleans up a proof should also receive the long reasoning log, in case it helps.

Anthropic's math-olympiad plugin says it should not. Its file `presentation_prompts.md` contains a Presentation Pass Prompt, meant to be pasted to a fresh subagent (a separate agent started for this one job) along with the verified proof. That subagent must have no discovery context; the file adds, "that's the point." The prompt opens by fixing the role:

> You are given a **verified, correct proof**. Your job is not to check it — it is correct. Your job is to find the **cleanest presentation**.

It then explains that the order in which a proof was discovered is almost never the order in which it should be read. So the engineer passes the prompt and the verified proof, and leaves the log out.